**Q: How do I learn to test whether my prompts work? Using Claude on Vertex AI.**

Look at the "Prompt evaluation" module of the Claude Academy course "Claude with Google Cloud's Vertex AI". An eval, short for evaluation, is the term that the module uses for this kind of testing. After an introductory lesson on prompt evaluation, it walks through a typical eval workflow, generating test datasets and running the eval. Two lessons then cover grading: one on model-based grading and one on code-based grading. It is the second module of the course, directly before "Prompt engineering techniques", and it finishes with a quiz on prompt evaluation.